A custom tool that sends a message is the way to deliver exact text to people partway through a Claude task. Code is a typical case. Progress updates, the short notes that Claude writes between tool calls (display setting in beta on the Messages API), are not the right channel for such content: the text of a progress update is a summary, meant for a status line. Give Claude the message-sending tool when the precise wording matters mid-task.